Unnoticed math errors destroy the credibility of a company tear sheet, so a metric that can't be made consistent is shown as "N/A" instead of as a wrong number. That label is the second resort: Claude is told to try a recalculation from the raw data first and to mark the metric only when the inconsistency remains. The reasoning and the procedure both belong to the validation rules in Step 3b of the tear-sheet skill, part of the S&P Global plugin in anthropics/financial-services on GitHub.